**Q: Am I right that "verified" in a Claude Security report doesn't vouch for code that a lost researcher was supposed to read?**

You are right. "What was verified", the closing paragraph of `CLAUDE-SECURITY-RESULTS.md` in the Claude Security plugin for Claude Code, gives the pipeline that produced the findings, the votes each finding survived, and the stamp's `verification.status`. If that status is "verified" and a researcher did not return, the plugin's report spec requires the report to say that "verified" does not cover the missing readings. For any status other than "verified", the report has to explain in plain language what it means and what to do about it, and the spec adds "do not bury it."